Farah has been guessing from Task Manager which program Claude Desktop used to reach a user's server from Windows. The app's log answers the question directly.

For SSH remote sessions, she opens `ssh.log` in Claude Desktop's logs directory and searches for two strings:

* `master ready for` means the OpenSSH client connected.
* `[SSH2Connection] Connected to` means the built-in client connected.

If both appear for one connection, the later one counts.

To learn why that client was chosen, she searches for `this connection attempt uses`. For example, that line ends with `host_kept` for a host already in use. With `sshTransport` unset or `auto`, a host that the device has reached only with the built-in client stays on it unless the cause was temporary.